A remote MCP (Model Context Protocol) server that people use in Claude can authenticate Claude in one of three ways. With OAuth 2.0, each user signs in to the developer's service with their own account at the moment they connect. With a static credential, Claude attaches an API key or bearer token to a request header on every call, and on a custom connector the person who adds it enters that credential once. With no authentication, the server answers anyone who has its URL.